`increase_requests.list(status=["pending"], limit=100)` opens a three-step scheduled job that resolves Claude Enterprise members' requests for a higher spend limit. Step one is this listing call, which lives under `client.beta.organization.spend_limits` in the Python SDK. Step two applies the organization's approval policy, for example auto-approving when a member's current `amount` is below a threshold and routing larger caps to manual review. Step three approves or denies each request.

```python
import anthropic

client = anthropic.Anthropic()

increase_requests = client.beta.organization.spend_limits.increase_requests.list(
    status=["pending"], limit=100
)

for increase_request in increase_requests:
    print(f"{increase_request.id}: {increase_request.status}")
```